**Trimming history while a load test is running**

A site-reliability bot on the Claude Messages API uses compaction at a token threshold, the `compact_20260112` edit. To save storage, its code deletes everything ahead of each `compaction` block. The developer now wants to run load tests as async tools, where a result can arrive well after the call.

The deletion logic needs a condition. Ordinarily, messages that come before a `compaction` block can be dropped. When an async tool call was still running at the block, those messages must be kept so that the call can continue to accept results. The requirement doesn't stop when the load test completes: the messages stay even after the call ends.

The bot should check for running calls at each `compaction` block before trimming. Separate rules for compaction at a token threshold define when the retained messages can be dropped again.